Two colleagues at a furniture factory face a paperwork-heavy week. The buyer needs an alternative source for hardware, and the plant manager owes leadership an account of why output fell short. Anthropic's Claude for Manufacturing plugin has a process for each of them. For sourcing from another supplier, the buyer can have Claude prepare the request for quotes, then compare the bids that come back. For reporting on production, the plant manager can have Claude compile production data into one report. That report shows output against target, equipment downtime, and what the downtime and missed output cost. The plugin is built so the person responsible can review and approve work before it reaches a customer or supplier, which covers the buyer's request before it goes out.